**`CLAUDE_AUTOCOMPACT_PCT_OVERRIDE`**

`CLAUDE_AUTOCOMPACT_PCT_OVERRIDE` tells Claude Code at what percentage of the auto-compact window auto-compaction triggers. It accepts a number from 1 to 100. A low number compacts earlier in the window, while a high number goes no further than the window's default threshold. The variable affects main conversations and subagents alike, but only in sessions that compact before the model's context limit. On native 1M models outside cloud sessions, it also makes the default window 1M.

```bash
export CLAUDE_AUTOCOMPACT_PCT_OVERRIDE="50"
claude
```